An administrator who wants a team's Claude Code users limited to choosing among certain models, for instance the Sonnet and Haiku families, can do so with a model allowlist. That list belongs in managed or policy settings, under the key `availableModels`. To put those two families on it, the administrator writes `{"availableModels": ["sonnet", "haiku"]}`.